Before a professor sees an AI-assisted clinic draft, the student has seven items to tick off: read it all; test facts against the client's own documents rather than intake notes alone; research or strike assertions flagged [VERIFY]; supply verified information for [FACT NEEDED] gaps or remove the passage; ask whether the legal theory is right or better arguments exist; check caption, service and format under current local rules; and carry out the supervision step for the style set in CLAUDE.md. This list is the student review checklist included in `/legal-clinic:draft` output, from Anthropic's claude-for-legal repository.